A marketing coordinator at a language school, Tomasz, has written down the email chores that fill his week. He keeps the mailing list current, groups students by course level, sends term announcements, maintains the series of welcome messages, reuses layouts, looks after enrollment receipts and checks whether messages arrived. The school uses Sequenzy, and he asks how much of this a Claude plugin reaches.

The Sequenzy plugin, listed in the Claude marketplace and made by Sequenzy, names seven areas in its description: "subscribers, segments, campaigns, sequences, templates, transactional email and delivery stats."

Tomasz sets his chores beside those words. The mailing list falls under subscribers, the course-level groups under segments and the announcements under campaigns. His welcome series matches sequences, his layouts match templates, the receipts match transactional email, and his arrival checks match delivery stats. Each chore corresponds to an area that the listing names.